# Postmortem: three wrong turns before a Compliance API project listing worked

**Summary.** An engineer at a Claude Enterprise company wrote a script to list projects through the Compliance API. The script was finished on Monday and first returned data on Thursday. Each delay came from the credential.

**Monday.** The engineer searched Claude Console for the tenant's parent organization, the one that centralizes identity for the rest, hoping to create a key there. Claude Enterprise parent organizations are absent from `platform.claude.com`, and they carry no workloads, Claude API keys or Admin API keys. Compliance Access Keys are made in claude.ai **Organization settings**.

**Tuesday.** An organization admin of a linked Claude Console organization created a key at `platform.claude.com/keys/admin-keys`. This was a Console Admin API key (`sk-ant-admin01-...`), whose reach in the Compliance API ends at the Activity Feed and Safety Cases. Projects, along with chats, files, sessions in apps such as Cowork and Claude Code, users, organization metadata and organization settings, need a Compliance Access Key (`sk-ant-api01-...`). Only organizations in a Claude Enterprise tenant can get one.

**Wednesday.** A colleague passed along a key that came from `claude.ai/admin-settings/api-access`, which is the correct page. It was an Analytics API key. That page issues both types, and the analytics type is for the Claude Enterprise Analytics API alone, with no Compliance API access.

**Thursday.** An organization owner created a Compliance Access Key in claude.ai, a task open to primary owners and organization owners, and the script ran.

**Open item.** The key covers one organization, as new keys do unless they are created at admin.claude.com. Because access is set at creation, the team will settle which organizations it needs before requesting another key.